A new assistant professor of plant biology has an empty lab, no students yet and almost no software budget. He wants to know whether he can start alone and what a free option would really contain.

On the Claude Team plan for scientists from Anthropic, a Standard seat costs $0 per month under promotional pricing, against a regular price of $20 per month. The minimum is 1 seat, so he can begin by himself. A Standard seat includes:

- access to Claude Science (Anthropic's workbench for scientific research), Claude Code and Cowork
- plugins for scientific databases and skills
- shared projects and file creation
- central billing and administration
- single sign-on (SSO)

The $0 price is for verified research groups and lasts 12 months from sign-up. It has limited availability and is confirmed after verification.